**An MCP server gave my client an icon with a `file:` path. Load it or refuse?**

Refuse it. The Model Context Protocol specification (2026-07-28) says clients MUST reject icon URIs that use unsafe schemes and redirects. Examples of unsafe schemes are `javascript:`, `file:`, `ftp:`, `ws:` and local app URI schemes. The only acceptable values for an icon's `src` URI are HTTPS and `data:`. Checking the starting URI isn't sufficient, either: while fetching, your client has to disallow scheme changes and redirects to hosts on a different origin. An HTTPS icon URL that redirects to another origin therefore gets rejected as well.